**Q: We'd like one set of Claude Code rules reused across several repos. Do symlinks work?**

They do. The `.claude/rules/` directory supports symlinks to a whole directory or to a single file:

```bash
ln -s ~/shared-claude-rules .claude/rules/shared
ln -s ~/company-standards/security.md .claude/rules/security.md
```

There are two conditions when the link's target is outside your working directory, because Claude Code treats such a symlink like an external import. First, the linked rules stay unloaded until you approve external imports for that project. Second, even after approval, only the linked rules without a `paths` field load, so path-scoped ones don't come through.

To load shared rules without the approval, keep them in `~/.claude/rules/`, where they apply to every project on your machine.